**Subagents in Claude Code cloud sessions**

Subagents let Claude offload research or parallel work in a Claude Code cloud session. Claude spawns them with the Agent tool, and the work happens in a separate context window, which keeps the main conversation lighter. Subagents defined in the repository's `.claude/agents/` directory load automatically. Projects, in which Claude starts and tracks many cloud sessions for one body of work, are an exception to check: whether a repository's subagents load there depends on the thread.